`allowed_bots` is an input of the Claude Security GitHub action that matters for scheduled scans. GitHub usually runs a scheduled workflow as whoever last changed its `cron` line. If that is an app, such as a merge queue, the scheduled scan job fails unless `allowed_bots` names the app. The sample workflow shows this value for a merge queue:

```yaml
        with:
          allowed_bots: github-merge-queue[bot]
```